The Gmail inbox traps guide in Anthropic's Small Business plugin says that its rule against reproducing authentication codes "hardens as the output travels." A code in the chat is bad. A code in a Slack post or a saved document is worse, because it outlives the conversation and reaches people who were never in it. Outward writes therefore get the strictest reading of the rule.